The Claude Team plan for scientists gives verified academic and non-profit research groups discounted pricing for 12 months from sign-up. Once those 12 months have passed, seats renew at the then-current price for this plan, meaning whatever the plan costs at the time of renewal. Anthropic notifies the workspace admins before the renewal happens, and the plan's terms apply.